At the end of every chapter, a studio making a text adventure game deletes the oldest messages from the player's history, and the narrator then forgets earlier plot events. The game calls Claude Opus 4.7 through Claude Models on Google Cloud (Google managed).

On-demand compaction lets the game replace finished chapters with a summary. The game sends the history with `"compaction": {"type": "summarize"}` and the beta header `compact-2026-09-04`, then places the returned `compaction` block first in `messages`, removing what it summarized.

The Google-managed offering has this feature in beta through the Messages API. Supported Opus models are Claude Opus 5.6, 5.5, 5, 4.8, 4.7 and 4.6, so the studio's model qualifies. Also covered are Claude Fable 5.2, 5.1 and 5; Claude Mythos 5.2, 5.1 and 5; Claude Sonnet 5.6, 5.5, 5 and 4.6; and Claude Haiku 5.5.